A data engineer at a hotel group is building an AI agent for the revenue team. The team has its own way of analyzing how guests move between channels, and he needs that journey data to flow into the agent through queries. The company keeps the data in Adobe Customer Journey Analytics.

The Adobe Customer Journey Analytics plugin in the Claude marketplace addresses this case. According to its listing, users can query metrics, dimensions and segments programmatically. The listing gives the purpose as integrating cross-channel journey data into "your AI agents, workflows, and applications" and building "analysis pipelines that match your own methodology." That last phrase covers his situation, since the revenue team wants to keep its own method.

He can find the plugin at claude.com/marketplace/plugins/adobe-cja and select "Add to Claude." Its tools include `find_Metrics`, `find_Dimensions`, `find_Segments` and `run_Report`.